**Q: People are mid-task with Claude in Slack. Will changing the Claude Tag guest policy interrupt them?**

It can, and the timing depends on where you change it. The guest policy (`guest_policy`) decides what Claude does while a Slack guest is in a channel. In the Claude Tag API (beta, Claude Enterprise only), changing it on a channel can end that channel's running sessions, including when Set Up Slack Channel makes the change. Those sessions end in the background, and the response comes back without waiting for them. A workspace-level change ends nothing immediately. Afterward, a session in a channel that inherits the policy can end the next time it receives a message.